Checking the config of a Celigo flow, export, import, connection or mapping against best practices starts with the user pasting that config in. A command in the Celigo plugin for Claude then goes through the pasted resource config and flags the issues it finds. In the plugin's set of slash commands, this one is:

```
/celigo-review-config
```